Last quarter Tomás, a desktop administrator at a logistics company, pointed Claude Desktop at an `ssh` program installed in each user's own app-data folder. This week he switched the Windows fleet to the client that comes inside the app, and now nobody can reach a remote machine.

Two Claude Desktop settings for SSH remote sessions are in conflict. `sshTransport` chooses the client, and the value `builtin` means the built-in client for every host. `sshClientPath` names a particular SSH program. When `sshTransport` is `builtin` and `sshClientPath` starts with `%LOCALAPPDATA%\`, SSH connections fail.

Tomás fixes this by removing `sshClientPath` and keeping `sshTransport` at `builtin`. If his company uses a bootstrap server or the Enterprise Admin Console, he makes the change there, not only in the registry, because that configuration replaces both registry values.